The most common reason a cash forecast is quietly wrong, says Anthropic's cash-flow-snapshot skill, is card spend already made but not yet coded into the books. Its remedy is to count outstanding card transactions and unsubmitted expenses as known outflows, whether or not the ledger has an entry for them. The output then states the addition and its origin, a sentence the skill describes as often the single most useful line. In this skill from the small-business plugin, the system those transactions and expenses are pulled from is Ramp.